**A search indexer that reads but never changes anything**

To power site-wide search, a knitting-pattern shop needs an indexer that pulls in what its Claude integration has stored: uploaded charts, bulk-generated descriptions, helper conversations. The indexer must be unable to modify any of it, and the developer dreads listing permissions one by one.

Wildcards do the job on Claude Platform on AWS. Its IAM actions are named `VerbNoun` in the AWS convention, with verbs assigned so that two patterns mark a clean read-only boundary:

```text
aws-external-anthropic:Get*
aws-external-anthropic:List*
```

Read-only here reaches real content, which suits an indexer. `GetFile` downloads file bytes, `GetSkill` downloads skill bytes, `GetBatchInference` downloads batch results, and `GetSession` reads a session's conversation history. The same reach is the warning: any principal (an IAM identity) given these wildcards gets that content too, and not merely names and metadata.